`fallback-credit-2026-07-01` gates fallback credit, the beta Claude Platform feature that bills a retry on another model at cache read prices when it sends a refusal's token. Its supported models, by family:

- Opus: `claude-opus-5-6`, `claude-opus-5-5`, `claude-opus-5`
- Sonnet: `claude-sonnet-5-6`, `claude-sonnet-5-5`
- Fable: `claude-fable-5-2`, `claude-fable-5-1`, `claude-fable-5`
- Mythos: `claude-mythos-5-2`, `claude-mythos-5-1`

Python SDK calls enable it with `betas=["fallback-credit-2026-07-01"]`.